**What makes an app owner believe an eval score**

A score of 82% persuades the owner of a Claude-powered application only if they accept the cases behind it. They must have looked at the inputs and agreed that these reflect real traffic, leave out nothing obvious and contain nothing that doesn't matter. Qualified answers send the set back for a fix and another look. Skip this and the result is technically runnable but practically ignored. The step is the owner's sign-off on the eval's inputs.